A developer with a prompt template but no real values for its `{{variables}}` can have Claude invent them. The approach is to embed the whole template in a second prompt that requests one test case, with every variable given a full, complete value. In the Claude Cookbook's Python notebook on generating synthetic test data (published August 16, 2024), the function that builds this wrapping prompt is `format_prompt_template_for_synth_evals`. Its first argument is the template, and its second, `examples`, defaults to `None`.

```python
prompt_template = "Answer this customer question: {{QUESTION}}"
synth_eval_prompt_ready = format_prompt_template_for_synth_evals(prompt_template)
```